After a phishing email made the rounds, a systems administrator loops over the whole staff list to log everyone out of Claude. Two requests fail with `400`: one for the head of the company's account and one for the administrator herself.

Both refusals are built into the Claude API's Sign Out User endpoint (`POST /v1/organizations/users/{user_id}/sign_out`), which is in beta for Claude Enterprise organizations and requires `anthropic-beta: admin-user-sign-out-2026-10-08`. The value of `error.details.error_code` tells them apart:

- `cannot_sign_out_primary_owner` means that the member is the organization's primary owner, whom no API key or token can sign out.
- `cannot_sign_out_self` means that the member is the user the API key or token belongs to.

Switching credentials never helps with the primary owner. Her loop should skip both people rather than count them as unexpected failures.